Directory connectors and custom connectors follow different rules in Claude for embedded sites, the websites that an MCP App loads in an `<iframe>` in its view. A directory connector has a listing in the Connectors Directory. A custom connector is one that a user adds to Claude by URL. For embedded sites specifically, a connector counts as custom when a user added it by URL and its address matches no directory listing.